**Q: Our team manages a Bedrock memory store through Anthropic's Terraform provider. As I understand it, changing where the memories are kept forces a replacement instead of an in-place update. Right?**

Yes. The optional `backend` argument of `anthropic_beta_bedrock_memory_store` sets where the store's memories are kept, and it can't be changed after create. Configuring a different value replaces the resource: Terraform destroys it and creates it again.

If you omit `backend` or set it to null, it means `{"type": "managed"}`. When you do set it, the nested schema requires a `managed` attribute.

Replacement deletes the store, so Terraform refuses it while `deletion_protection` is `true`, which is the default. You would have to set that to `false` and apply the change first.